# FAQ: large repositories and Claude Code plugin marketplaces

**Cloning our marketplace runs past the clone timeout. Could a git submodule be the reason?**

It could be on Claude Code versions before v2.1.295. Those versions fetch every submodule in the marketplace repository, nested ones too, and a big one can outlast the timeout. Version v2.1.295 and later fetch only the submodules that hold plugin files.

**Our plugin is at `./plugins/formatter`. Which submodules will v2.1.295 or later still fetch for it?**

There are three kinds. The first contains the plugin: it is `plugins/formatter` itself or a directory above it. The second is contained by the plugin, at any depth under its directory. The third is the target of a symbolic link committed to the repository. A plugin at the marketplace root, with `"source": "./"`, follows a different all-or-none rule.

**Is there a way to get no submodules, whatever the version?**

Add the marketplace with `--sparse`, or set `sparsePaths` on its marketplace source, the object that says where Claude Code fetches the marketplace file. Only the directories you name are checked out and no submodule is fetched. Releases older than v2.1.295 behave this way as well.

**One plugin lives in a separate, very large monorepo. Must users download all of it?**

Not necessarily. Give that entry in `marketplace.json` a `git-subdir` source:

```json
{
  "name": "formatter",
  "source": {
    "source": "git-subdir",
    "url": "https://github.com/your-org/monorepo.git",
    "path": "tools/formatter"
  }
}
```

When the URL uses `https` or SSH and the git host supports partial clones, the plugin can install without most of the monorepo's other files being downloaded.